Empty `content` or JSON that breaks off partway can show up in a Claude API structured-output response from Claude Opus 5.6 or Claude Sonnet 5.6 when the output never satisfied the schema. The response may also hold tool calls, and executing them is not permitted. The right handling is to throw away the entire response. The marker that identifies it is the `stop_reason` value `"schema_enforcement_failed"`.